The Message Batches API, Anthropic's asynchronous way to send many queries to Claude, has scalability for big data among its listed benefits. Anthropic says developers can use it to handle large-scale tasks without infrastructure concerns. The examples given in the October 8, 2024 announcement are dataset analysis, classification of large datasets and extensive model evaluations.